An accounting team at a digital-asset exchange has labelled its TRES Finance consolidation rules in a house style for years, and the team lead does not want new ones to look out of place in the list. The `tres-rollup-rules` skill in the TRES Finance plugin for Claude Code starts by matching the organization's existing convention. From the names of Active and Pending rollup rules, it infers the separator, the field order, the casing and how direction, fees and interval are denoted, then names new rules the same way. Names are to be human-readable and unique within the proposal set. Each name is used identically in three places: the HTML report, the proposal table in chat and the `name` field of the create mutation.